# Troubleshooting: wrong or unparseable JSON when using web search

**Symptom.** A Python or TypeScript application sends a Claude API request that combines JSON outputs (a schema in `output_config.format`, part of structured outputs) with a server tool such as web search. It uses the SDK's parse helper, and the result either fails to parse or holds something other than the final answer.

**Cause.** A response that involves server tools can contain more than one `text` block. Earlier blocks may hold prose, or even JSON, that Claude wrote around a tool call. The JSON to use sits in the last `text` block. The parse helpers in the Python and TypeScript SDKs read the first `text` block, so they can pick up that earlier material. When the early block happens to be JSON, the mistake is easy to overlook.

**Fix.**

1. Replace the parse helper with `client.messages.create()` for any request that includes server tools.
2. Check the stop reason on the response.
3. Select the final block whose type is `text`.
4. Parse that block's JSON in application code.

**If parsing still fails.** Return to step 2. Two things can end a response early: a refusal, and reaching the token limit. Either one can leave the output unfinished, which is why the stop reason check belongs ahead of the parsing step.

**If the output does not match the schema.** Claude failing to match a schema is a rare case, but it can happen, and the request might be billed anyway. Retry logic should account for this, because an attempt that produced nothing usable may still appear as a charge.